**Three requirements, three answers: preserved thinking when the company runs on AWS**

An engineering group standardizes on AWS and collects requirements from three projects. Each project depends on preserved thinking, the Claude feature that determines whether a model can use thinking blocks (earlier reasoning) returned in the conversation history. AWS offers three routes to Claude, and their preserved thinking support differs:

| Route | Models listed | APIs listed |
| --- | --- | --- |
| Amazon Bedrock | Four | Messages API |
| Amazon Bedrock (bedrock-runtime) | Nine | Messages API |
| Claude Platform on AWS | Seven | Messages API, Managed Agents |

**Project one needs Claude Opus 5.6 in Managed Agents.** Claude Platform on AWS fits, because it is the only AWS route that lists Managed Agents. Its seven models are Claude Fable 5.2, Claude Fable 5.1, Claude Opus 5.6, Claude Opus 5.5, Claude Sonnet 5.6, Claude Sonnet 5.5, and Claude Haiku 5.5.

**Project two needs Claude Mythos 5.1 in the Messages API.** Amazon Bedrock (bedrock-runtime) fits, since its nine models include both Claude Mythos versions. Claude Platform on AWS doesn't: its list is the Claude API's list with exactly Claude Mythos 5.2 and Claude Mythos 5.1 removed.

**Project three needs Claude Mythos 5.1 in Managed Agents.** No AWS route lists that combination. The route with the Mythos models covers only the Messages API, and the route with Managed Agents omits the Mythos models. For Claude Mythos 5.2 or 5.1 in Managed Agents, preserved thinking is listed on just two platforms: the Claude API and Claude Models on Google Cloud (Anthropic managed). This project must use one of those, or change its model or API to stay on AWS.